A crowdfunding site stacks three third-party login options, and the developer wants the other two to line up with the new "Continue with Claude" one. What are its measurements?

The Claude button for Claude Platform OAuth (in beta, subject to change, and possibly unsuitable for production) has these sizes at its default font size of 14 pixels, on a page whose root font size is 16 pixels:

- Height: 40 pixels
- Padding: 8 pixels above and below, 12 pixels at the sides
- Corner radius: 8 pixels
- Border: 1 pixel
- Logo: 20 by 20 pixels
- Gap between logo and words: 10 pixels
- Text: 14 pixels, weight 500, in the system's sans-serif font

If the neighbors must be taller, the Claude button can grow through the `font-size` line in its CSS. All of these sizes then scale together, except the border.